Aabhas Sharma, CTO of Hebbia, and Nico Christie, Co-Founder and CTO of Shortcut AI, were both quoted in Anthropic's February 5, 2026 finance article. Sharma said, "With Claude Opus 4.6, creating financial PowerPoints that used to take hours now takes minutes," and reported improvements in attention to detail, spatial layout, and content structuring. Christie said, "Real-world tasks that were challenging for Opus [4.5] suddenly became easy," and added, "This feels like a watershed moment for spreadsheet agents on Shortcut."